**I moved a classification job from Claude Haiku 4.5 to Claude Haiku 5.5 and left the prompt completely alone, yet my input token numbers jumped by almost a third. Did I break something?**

Probably not. A rise of that size is expected, because the same input text produces approximately 30 percent more tokens on Claude Haiku 5.5 than on Claude Haiku 4.5. Haiku 5.5 runs on the newer tokenizer that Claude 4.7 and later models use, and all models with that tokenizer show the increase.

As a rough illustration, a prompt that counted as 1,000 tokens on Haiku 4.5 would land near 1,300 on Haiku 5.5, though the real figure varies with the content. Multi-turn conversations can grow further for a separate reason: Haiku 5.5 keeps thinking blocks from all earlier assistant turns in context and counts them as input tokens.